A computer science student has cloned a set of sample AI projects from GitHub for a weekend experiment. Before running anything, he wants to know what credential he needs and whether getting an account will cost him money.

The projects are Claude Quickstarts, in the repository anthropics/claude-quickstarts, and its README names one requirement for getting started: a Claude API key. The quickstarts are applications built on the Claude API, so the key is needed to use them. Since the student does not have one yet, he can sign up for free at console.anthropic.com. With the key in hand, he can move on to whichever quickstart he chooses.